**The two compaction betas on the Claude API**

`compact-2026-09-04` and `compact-2026-01-12` are separate beta flags for compaction, the Claude API feature that condenses a conversation's earlier turns into a summary that takes their place. The first flag covers compaction on demand, where a separate request returns the summary. The second covers compaction at a token threshold, where the request that crosses the limit writes the summary. In Python, the chosen flag goes in the request's `betas` list.

```python
COMPACT_BETA = "compact-2026-09-04"    # compaction on demand
THRESHOLD_BETA = "compact-2026-01-12"  # compaction at a token threshold
```